A library assistant streaming from the Claude API receives a catalog lookup followed by two further tool calls. The lookup only reads data and needs nothing from the others, so it can begin while they are still arriving. The loop first checks the lookup's parsed input against its schema, then runs it, and keeps the output only when the response ends with the stop reason `tool_use`. The cue for that early launch is the `content_block_stop` event, which the stream sends separately for each tool call as it completes.